A junior analyst preparing for interviews at consulting firms wants to know which AI tools she might find on her desk at Bain, and what consultants actually do with them.

According to the August 25, 2026 announcement of Bain & Company's partnership with Anthropic, Bain's teams work with five Claude products: Claude.ai, Claude Cowork, Claude Code, Claude for Excel, and Claude for Microsoft 365. They use these for four kinds of work. Teams build and test complex models, conduct research, pressure-test inputs and assumptions, and explore multiple business scenarios. Claude was rolled out to all 19,000 Bain employees as part of the firm's wider suite of AI platforms and tools, covering client work and internal operations alike.